**Quick hardening tips for an API key I'm giving an agent through a vault?**

Two changes shrink the exposure of an `environment_variable` credential in Claude Managed Agents (beta).

First, set `"injection_location": {"header": true}` on create so that the secret is substituted only into request header values. Most services read an API key from a header, while request bodies are often assembled from content the agent is working with, making the body the broader exposure surface. Body substitution is needed only when your client sends the secret there.

Second, issue a key limited to the permissions the agent needs. The sandbox sees just a placeholder, but the agent can still do anything the key allows, so extra permissions raise the potential damage if it behaves unexpectedly.